**Worked example: four MCP exchanges over HTTP**

A team tests Model Context Protocol (MCP) clients against two HTTP servers. Server A is modern-only: it speaks revision `2026-07-28` or later, where every request carries its version in `_meta` and in the `MCP-Protocol-Version` header. Server B is legacy: it speaks `2025-11-25` or earlier and expects an `initialize` handshake.

*Exchange 1: modern client, Server A.* The client skips `server/discover`, which is optional, and sends a request. The server does not support the requested version and answers with `UnsupportedProtocolVersionError`. The client retries using a version that both support, and the pairing works.

*Exchange 2: dual-era client, Server A.* A dual-era client supports both eras and opens with a modern request. That request either succeeds or returns a modern error, and in both cases the client stays modern. On stdio the matching signal would be a `server/discover` probe that returns a `DiscoverResult` or `UnsupportedProtocolVersionError`.

*Exchange 3: dual-era client, Server B.* The same modern request comes back with a `4xx` status, and the body holds no recognized modern error. The client falls back to `initialize`, and possibly one step further to the deprecated HTTP+SSE transport. The pairing works.

*Exchange 4: legacy client, Server A.* The request lacks the required headers, so server validation rejects it with `400 Bad Request`. Had the client used the deprecated HTTP+SSE transport, its opening `GET` would have failed instead. This pairing fails.

Exchanges 2 and 3 show why a dual-era client on Streamable HTTP inspects the body of a `400 Bad Request` before falling back. A recognized modern JSON-RPC error identifies a modern server, and any other failure identifies a legacy one.